**Emptying a Claude Tag Bundle's repository list from each client**

Clearing a Bundle's write access list or read-only list means sending an empty list in the form that your client uses. The update goes to Update Bundle Repositories in the Claude Tag API, a beta that only Claude Enterprise organizations can use. Go and Java each have their own empty-list syntax, while the CLI has a separate flag per list:

| Client | Write access list | Read-only list |
| --- | --- | --- |
| Default form | `[]` | `[]` |
| Go | `[]string{}` | `[]string{}` |
| Java | `List.of()` | `List.of()` |
| CLI | `--repository '[]'` | `--read-only-repository '[]'` |